**Q: How does the StockPilot reorder-policy skill signal when it should be loaded?**

It does so in the YAML frontmatter at the top of its SKILL.md, in Anthropic's `anthropics/cwc-workshops` repository. The frontmatter has two fields, `name` and `description`:

```yaml
---
name: reorder-policy
description: How to decide whether and how much to reorder a SKU. Load this whenever a task involves reorder recommendations, purchase orders, or "should we restock" questions.
---
```

The description carries two pieces of information. Its first sentence states the subject: deciding whether to reorder a SKU and in what quantity. Its second sentence names three triggers for loading the skill: reorder recommendations, purchase orders, and "should we restock" questions. StockPilot is the example inventory agent from Code with Claude 2026 Workshop W5.